**Self-test: five true-or-false items on Claude JSON outputs**

JSON outputs are the structured outputs feature that controls the format of a Claude Messages API response. Decide each item before reading its answer.

**1. Structured outputs are enabled by declaring a special tool.**
False. They are not a separate tool. They enhance the Messages API's response format, its tool parameter validation, or both.

**2. Any response to a structured outputs request will parse.**
False. The guarantee of valid, parseable output that fits the JSON schema covers a response that finishes normally.

**3. `output_format` is the parameter name at the API level.**
False. The canonical parameter is `output_config.format`. `output_format` is a convenience that some SDK methods accept, `.parse()` among them. A direct `messages.create()` call passes `output_config: {format: {...}}`, while the recommended route is `client.messages.parse()`, which checks the response against the schema automatically.

**4. A schema can mark one string as a UUID and another as a duration.**
True. `uuid` and `duration` are both supported string formats, as are `email`, `uri`, `hostname`, `ipv4`, `ipv6`, `date`, `time` and `date-time`.

**5. In the TypeScript SDK, a Zod `z.record()` field returns whichever keys Claude chooses.**
False. The SDK sends it as an object with no keys, and the result is `{}` without any error. A Python `dict[str, float]` field ends the same way. Either spell out the keys in the schema or model the data as an array of `{key, value}` items.